# Troubleshooting: a developer cannot use Claude Code after a move to Claude Enterprise

These entries apply to teams migrating Claude Code access from Claude Console (API) to Claude Enterprise.

**Signing in through SSO did not create an account.** Check how single sign-on is configured. When an Enterprise organization's SSO is login-only, signing in creates no account, and the user has to be invited manually. Turn on JIT (just-in-time) or SCIM provisioning before telling developers to log in.

**The user shows "Unassigned" status after a SCIM sync.** No seat was available for that user. Enough seats need to be purchased before the sync is triggered from Organization settings → Organization and access → Directory sync (SCIM). The same Organization and access page shows which seat type each user received.

**The user has a seat but no Claude Code access.** Confirm in admin settings that Claude Code is enabled for the Enterprise organization. Where features are scoped with custom roles or groups, also confirm that the developer's group has been granted Claude Code.

**Claude Code is still authenticated against the Console organization.** Provisioning an account does not change the login. The developer must re-authenticate, switching the login method from Console to the Claude Enterprise organization. CLI session history is stored locally and needs no migration.

**Claude and Claude Code both stopped working partway through the month.** A user on a consumption seat who reaches their spend limit is blocked from both until the next billing period starts or an admin increases the limit. An Owner can set a limit to "unlimited," but every bit of consumption is still billed.